A virology postdoc infects a dish of cells, but each cell catches the virus at a different moment. When she plots her measurements by hours after infection, early and late cells blur together and the trend disappears.

Anthropic's Bio-Research plugin has a prompt for this in its scientific-problem-selection skill. The skill offers "intuition pumps," systematic prompts for generating research ideas, and Intuition Pump #5 is called "Pick a New Axis." It starts from the observation that time is almost always the x-axis for dynamic processes, then asks what other coordinate could take its place. Its example fits her dish: use "infection progression" markers instead of time, which makes it possible to monitor asynchronous cells. The question that the skill has Claude put to the scientist is: "What non-temporal coordinate could reveal new biology in your system?"